# Questions and answers: keeping Claude Tag tidy in a Slack channel

Claude Tag is Claude as used in Slack through `@Claude` mentions. These answers cover reducing noise and clearing out old information.

**How do I get Claude to speak only when someone tags it?**

Send `@Claude stay quiet in this channel unless tagged.` The message describes standing behavior for the channel, so Claude applies it beyond the conversation you are in.

**A scheduled digest is cluttering the channel. Do I need an admin?**

No. Every channel member is able to disable a scheduled job, also called a routine. Say which job you mean:

```text
@Claude disable the daily digest job.
```

**How can I see what Claude has stored about our channel?**

Ask it. Claude chooses what to save to channel memory, so asking is how you see what it kept:

```text
@Claude what do you remember about this channel?
```

**One of those entries is stale. Can I just say "clean up your memory"?**

That phrasing leaves Claude guessing which entries are out of date. Point to the specific one:

```text
@Claude that's outdated — forget the entry about the old project name.
```

**Claude has stopped reading our channel. How do we bring it back?**

Mention `@Claude` there. The mention gets a reply, and Claude resumes reading the channel.